**Server-side context editing and compaction: use and limits**

Server-side context editing and server-side compaction are the Claude API levers for agent loops in which bulky results accumulate over many turns. Both reduce the accumulated history on the server side. They are not worth applying in two cases: the loop is short, or the content that would be cleared is still needed. Each edit also has a price in prompt caching, since the cache breaks from the edited point onward.